A volume on `/home/node/.mcp-inspector` does two things when MCP Inspector v2, the developer tool for Model Context Protocol servers, runs in Docker. It keeps the server list, and it also switches secret storage from memory to a `secrets.json` file on the volume. That file is plaintext unless a key is supplied. Root can read it, as can every member of the host's `docker` group, which is equivalent to root, and anyone who obtains a backup, snapshot or copy of the volume.